At 3:00 in the morning a professor won't respond, and a college student juggling coursework with internships and jobs may still need help. One answer would be a generator that solves a single problem in three seconds. The CEO who raised this example in Anthropic's case study said his company is aiming at more: "We're creating a platform where students spend hours actually learning and understanding the material." He is Esan Durrani, and the Claude-powered platform is StudyFetch.